To get structured feedback on whether a screen is usable, has a sound hierarchy and stays consistent, a Claude Cowork user with the Design plugin runs `/design-critique`. When the job concerns the design system itself, whether auditing it, documenting it or extending it, the command to use is `/design-system`. Both come with the Design plugin, whose availability can depend on an admin if an admin manages plugins.